**What "audience" and "tenant" mean in `aud_tenant`**

The two halves of `aud_tenant` name two parties: the audience is the authorization server receiving the grant, and the tenant is your account on that server. The optional field belongs to `wag` credentials for workload authorization grants (beta, Claude Managed Agents). Java and PHP call it `audTenant`; C# and Go call it `AudTenant`. Your issuer is identical across all your accounts, so this value lets the server issue a token for the right one.

```json
{
  "type": "wag",
  "mcp_server_url": "https://mcp.example.com/mcp",
  "aud_tenant": "acme-prod"
}
```